Checking where a Pine Labs payment link currently stands can be done for one link at a time or for a whole date range as a report. Either request returns the link details and the current status, and either can be put to Claude in plain language after the merchant account is connected with the plugin named Pine Labs Payments Assistant.